The maintainer of an open-source mapping library on GitLab has forty well-described issues and little time to write the code. He hesitates to hand them to an AI tool, because he expects the output to ignore the project's conventions and cost him an evening of cleanup.

Claude Code for GitLab CI/CD, currently in beta, suits this backlog. From a description of what is needed, Claude proposes a complete merge request (MR) that contains the changes and an explanation. It can also turn an issue into working code with a single command or mention. With the optional mention-driven triggers set up, an issue comment is enough:

```text
@claude implement this feature based on the issue description
```

On conventions, Claude follows the guidelines in the project's `CLAUDE.md` file and the patterns in the existing code.